**How to switch a Claude in Microsoft Foundry deployment to the other hosting option**

Claude in Microsoft Foundry has two hosting options, Hosted on Azure and Hosted on Anthropic, and you choose one when you configure a deployment. Moving to the other one takes three steps.

1. Create a new deployment of the model's other hosting version. It can sit in the Foundry resource you already use or in a new resource.
2. Change your application so that the `model` parameter carries the new deployment name.
3. Once traffic has moved, delete the old deployment.

Your choice in step 1 decides how much else changes. Reusing the same Foundry resource keeps the endpoint URL and authentication as they are. With a new resource, you must also point the application's endpoint and credentials at it.

Suppose you run Claude Opus 5.5, which is offered under both options, and you named the new deployment `opus-anthropic-hosted` in the same resource. In the Python SDK, only `model` changes:

```python
from anthropic import AnthropicFoundry
from azure.identity import DefaultAzureCredential, get_bearer_token_provider

token_provider = get_bearer_token_provider(
    DefaultAzureCredential(), "https://ai.azure.com/.default"
)

client = AnthropicFoundry(
    resource="example-resource",  # same resource as before
    azure_ad_token_provider=token_provider,
)

message = client.messages.create(
    model="opus-anthropic-hosted",  # new deployment name
    max_tokens=1024,
    messages=[{"role": "user", "content": "Hello!"}],
)
print(message.content)
```

If the call fails with `Invalid model parameter`, make sure `model` holds the deployment name, then open the Foundry portal and confirm that the deployment exists and is configured correctly. In the C# and Go SDKs, the field to check is spelled `Model`.